The `--env` flag turns the output of `ant auth print-credentials` (in the Claude API's `ant` CLI) into bare `KEY=value` lines in .env format, with no `export`. They set `ANTHROPIC_AUTH_TOKEN`, plus `ANTHROPIC_BASE_URL` when the profile has one. `set -a` exports them to child processes. Unset `ANTHROPIC_API_KEY` first, as the API key wins over the token when both are set.

```sh
unset ANTHROPIC_API_KEY
set -a; eval "$(ant auth print-credentials --env)"; set +a
python my_script.py
```